A platform that serves end customers through a Microsoft Foundry deployment hosted on Anthropic creates Verification Portal enrollment links outside Foundry. The place to do it is the Claude API organization that originally created the customer's user profile. Microsoft Foundry itself doesn't offer the link-creation endpoint, `POST /v1/user_profiles/{id}/action_urls`.